The `search-strategy` skill in the enterprise-search plugin (GitHub repository anthropics/knowledge-work-plugins) gives Claude a three-part instruction for the fallback case it calls "Source unavailable", where one of the connected tools cannot be searched. Claude is to skip that tool, run the search on the remaining ones, and note the gap. The skill's own wording is "Skip it, search remaining sources, note the gap".